"Prepare Data" is Step 1 of the sysVI workflow in the scvi-tools skill of Anthropic's bio-research plugin. It loads datasets from different systems, records each one's system in `obs["system"]`, adds batch labels within each system (for example, different samples within a technology), concatenates the datasets, and saves the raw counts in a `counts` layer. Here `sc` is scanpy.

```python
adata1 = sc.read_h5ad("10x_data.h5ad")
adata2 = sc.read_h5ad("smartseq_data.h5ad")

adata1.obs["system"] = "10x"
adata2.obs["system"] = "Smart-seq2"

adata = sc.concat([adata1, adata2])
adata.layers["counts"] = adata.X.copy()
```